"Classification with Claude," a Claude Cookbook guide published May 19, 2024, builds a Python classifier that sorts insurance support tickets into 10 categories and measures each version on a 68-ticket test set. A random baseline scored about 10% accuracy and a simple prompt about 70%. Adding RAG (retrieval-augmented generation, here retrieving similar labeled tickets as few-shot examples) raised accuracy to 94%. Combining RAG with chain-of-thought reasoning, where Claude analyzes the ticket step by step before choosing a label, reached 97%. The notebook's code sets the model to `claude-haiku-5-5`.